Background sessions in Claude Code changed their git behavior in version 2.1.221. They commit and push to preserve work, open a draft PR only when the task calls for one, follow the git instructions in the user's CLAUDE.md, and always end by reporting where the work lives. In the same release, sessions forked with `/fork` began creating a new worktree of their own instead of working in the original session's checkout.